`block.input` is the parsed tool input, meaning the arguments of a tool call, on a tool-use block of a streamed Claude API message. In the Anthropic Ruby SDK, the blocks come from `stream.accumulated_message.content`, where `stream` was created by `client.messages.stream` with `tools:`. Although the input travels as fragments during streaming, the accumulated message holds it already parsed. The check on `block.type` compares against the Ruby symbol `:tool_use`.

```ruby
stream.accumulated_message.content.each do |block|
  puts block.input if block.type == :tool_use
end
```